**Proving the runner trusts the Agent Proxy's certificate**

Besides blocking other paths, a self-hosted Claude Code runner must reach the self-hosted Agent Proxy (public beta) and accept its certificate. Success shows as `PASS proxy answers with a trusted certificate`, and any problem shows as `FAIL proxy check failed`. Behind those lines is an `openssl s_client` connection to the proxy's host and port, limited to 10 seconds, with `-verify_return_error`. A proxy addressed by IP is matched with `-verify_ip`, and one addressed by name with `-verify_hostname`. The egress check script, `egress-check.sh`, reads the target from `PROXY_HOST` and `PROXY_PORT`.